**Q: Claude Code printed "Couldn't revoke the MCP sign-in for" and then a service name. Will it retry on its own, or do I need to do something?**

You need to handle it yourself. That message, and its plural form `Couldn't revoke <N> MCP sign-ins`, mean Claude Code was unable to revoke a sign-in you had made for an MCP (Model Context Protocol) connection. Go to the service named in the message and revoke the sign-in there. When the plural form appears with a count, revoke each of those sign-ins at the service the message names. The same advice holds in the Claude Code CLI, the Desktop app and cloud sessions.